**Q: I sent our DBA a Claude Tag setup link from the #analytics connect form to replace the warehouse credential. She filled it in, so the channel is on the new credential now, right?**

Not yet. A setup link lets someone who holds a service's secret submit it themselves in your Claude organization. When you send one from a workspace's or channel's connect form, either for a custom connector or for a credential that replaces an existing one, the place doesn't switch over automatically.

After the link has been used, open the connector's page in **Organization settings > Claude Tag** and, under **Assign access**, pick the new credential for #analytics yourself. A credential submitted through a setup link also becomes active only once an admin approves it on the **Requests** tab.